**Switching a Claude Tag Bundle to the repository that reused a name**

Say a Bundle's `acme/api` became `acme/api-v1` on GitHub, a different repository took `acme/api`, and only that newcomer should have write access. Starting with `["acme/api"]` fails with `repository_renamed`, while `["acme/api-v1"]` changes nothing. Begin with both names, which grants both repositories:

```json
{"repositories": ["acme/api", "acme/api-v1"]}
```

Follow it with a second request that names only the newcomer:

```json
{"repositories": ["acme/api"]}
```

Each body goes to Update Bundle Repositories in the Claude Tag API, which is in beta and available to Claude Enterprise organizations only.